A Python MCP tool that should hand back a record instead of plain text has two options in FastMCP, the server framework of the official MCP Python SDK. If the data needs complex validation, the return type can be a Pydantic `BaseModel`, and a schema is produced automatically. A `TypedDict` also works, with serialization handled by FastMCP. Anthropic's mcp-builder skill covers both in its Python guide as "Structured Output Types".

```python
class DetailedUser(BaseModel):
    id: str
    name: str
    email: str
    created_at: datetime
    metadata: Dict[str, Any]

@mcp.tool()
async def get_user_detailed(user_id: str) -> DetailedUser:
    user = await fetch_user(user_id)
    return DetailedUser(**user)
```